## Reuse the inference credential

**Reuse the inference credential** is an option of **Collector authentication** in the Enterprise Admin Console. With it, Claude Code in the terminal sends the organization's OpenTelemetry collector the bearer token, if there is one, from the **Helper script**, the gateway's sign-in, or the identity provider. That token can also make model requests as the developer, so use the option only for a collector that you operate. After the token expires, Claude Code sends data without a valid token until the next model request. If the collector refuses that data, it's lost.